Validate Plugin Marketplace Repository, in the Plugins API for Claude Enterprise organizations, is limited to 10 requests per minute per organization. It shares that limit with Validate Plugin Marketplace Archive, the endpoint that checks a `.zip` of a marketplace directory. Although repository validation is a `POST`, each request also counts toward the 300 requests per minute that Plugins API `GET` requests share.